**Handing a whole team the same Claude setup**

Marcus leads a support team of twelve. He has spent weeks tuning how he works with Claude, and now each new hire gets a checklist from him: connect these tools, copy these instructions. No two people end up with quite the same result.

Plugins solve the sharing problem. A plugin bundles skills, connectors, and more into one shareable package. Skills are reusable instructions, scripts, and resources that teach Claude a task, and connectors give Claude access to tools and data. Plugins are made for chat, for Cowork (where Claude takes a goal on the desktop and completes the work), and for Claude Code (the coding tool for the terminal and IDE). Marcus can package his setup as a plugin and share that ready-made bundle with the team in place of the checklist.